**Where Terraform finds who you are when it manages Claude in Slack**

When Terraform changes Claude's Slack settings through the Claude Tag API (beta), it needs a credential and an organization. The organization has to be a Claude Enterprise one that meets the Claude Tag API prerequisites, and its ID is written in the provider block as `organization_id`. The credential is an Enterprise Admin API key. Anthropic's provider picks it up from the environment, in the variable named `ANTHROPIC_API_KEY`.